`user.custom_tool_result` is the event that completes a custom tool call in Claude Managed Agents (beta). A custom tool is one that your own code executes. When the agent calls such a tool, it emits `agent.custom_tool_use` and then waits until a matching `user.custom_tool_result` arrives. If you run a self-hosted sandbox, the worker in that sandbox can be the code that runs the tool and posts this event.